For his thesis, a doctoral student in economics plans to run regressions on the answers of individual households, and he wonders whether an AI tool connected to survey data will hand him those rows. The Demographic and Health Surveys (DHS) MCP on the Claude marketplace will not. It queries the DHS Program's public aggregate-indicator API, and its listing states: "No individual-level survey records are exposed; microdata access remains governed by DHS's existing registration flow." Microdata here means the individual-level survey records themselves. The student still has to go through DHS's existing registration flow to obtain them. He can use the MCP for aggregate indicators on subjects such as fertility, mortality, and nutrition, which can be disaggregated by sex, age, residence, and wealth, but the household-level analysis depends on registering with DHS.